**I set instructions on a Slack channel expecting them to replace the workspace ones for Claude Tag, but both apply. Bug?**

No, that is how it's defined. In the Claude Tag API (beta, Claude Enterprise only), `instructions` accumulates. The nearest level doesn't override the others, as it does for `model`. Every level's text is joined, broadest first, with a blank line between: your organization's Slack defaults, then the workspace, then the channel. If the workspace and channel each hold one line and the Slack defaults hold none, the result is:

```
Answer briefly.

This channel covers the billing service.
```

Write the channel text as an addition to what's above it. When no level sets instructions, the value is `null`.